**Failing over across regions, accounts, or providers**

To give the Claude apps gateway a backup region, account, or provider, add further inference destinations after the primary one. List order is the order of attempts, and a response that fails over sends the request onward. Crossing to another cloud provider or to the direct Anthropic API puts the request under a different agreement, geography, and terms. All of this is configured in the `upstreams` list, where same-provider entries must have different `name:` values.

```yaml
upstreams:
  - name: bedrock-od
    provider: bedrock
    region: us-west-2
    auth: {}
  - name: anthropic-fallback
    provider: anthropic
    auth:
      api_key: ${ANTHROPIC_API_KEY}
```